Values left in a shell can change how self-hosted Claude Managed Agents behaves during a Docker Compose database restore. Idle cleanup, turned off as a prerequisite, can come back on through the terminal, which `unset CMA_SANDBOX_WORKSPACE_KEEP` prevents. The server can also end up making model calls with a base URL, API key or auth token that Compose forwarded from the shell. Running `unset ANTHROPIC_BASE_URL ANTHROPIC_API_KEY ANTHROPIC_AUTH_TOKEN` beforehand avoids that.